Several checks went red at once for a veterinary scheduling startup, and its engineer is tempted to rewrite the IAM roles by hand. The first message in **Test setup** begins "Anthropic could not assume the verify role", and others say a role "must have the setup template's trust policy".

The startup is adding an Amazon S3 bucket as customer-owned storage for Enterprise Frontier Safeguards (beta). Its roles don't have fixed names such as `anthropic-efs-ingest`. The AWS setup completed with the Claude Console dialog's file, in the account and region entered, and the dialog's command ran unmodified.

With those two checks clean, look at whether an AWS organization policy blocks Anthropic. A long list of failures doesn't imply many faults, because one policy refusing Anthropic can produce all of them. If a policy is responsible, leave the CloudFormation or Terraform setup files unchanged.